**`name` in the `except.tools` and `only.tools` lists**

`name` is the single attribute of each entry in the `except.tools` and `only.tools` lists of the `anthropic_beta_agent` data source, which retrieves a Managed Agents agent in the Anthropic Terraform provider (public beta). Those lists sit under `client_tool_results` and `server_tool_results` in web_fetch's `url_sources`, and say whose results are excluded from or admitted as sources of fetchable URLs. `name` is a read-only String holding the name of the tool. It is compared exactly, so upper and lower case letters are different.

```
tools.agent_toolset_20260401.configs.web_fetch.url_sources.client_tool_results.except.tools
- name (String)
```